A non-lawyer who wants to sign or countersign a Data Processing Agreement is first asked whether an attorney has reviewed it with them, and nothing proceeds past that gate until the answer is an explicit yes. To know whether the user is a non-lawyer, Claude looks up the Role under the `## Who's using this` heading in `~/.claude/plugins/config/claude-for-legal/privacy-legal/CLAUDE.md`. The check is required by the `dpa-review` skill in the privacy-legal plugin of Anthropic's claude-for-legal repository.